`allowed_domains` and `blocked_domains`, the domain filters of the `web_search` tool in the Anthropic Terraform provider's `anthropic_beta_agent` resource, follow the same format rules. Each entry is a plain hostname such as "docs.example.com", written with no scheme and no port, although an optional path suffix is accepted. A list may contain at most 64 entries. An empty list is rejected, so the field should be omitted when no filtering is wanted.

```terraform
# inside tools.agent_toolset_20260401.configs.web_search
allowed_domains = ["docs.example.com"]
```